**Landing fleet users on the organization sign-in screen (Claude for Government)**

For users to open Claude Desktop and see the organization sign-in screen straight away, the configuration has to be on the device before the app is. That configuration, which carries no secrets, consists of the bootstrap address and the settings that hold the app to Claude for Government. A later profile change calls for a full quit and reopen. The delivery mechanism is device policy, meaning machine policy on Windows and a configuration profile on macOS.